**Subagent settings in the `anthropic_beta_agent` resource**

The Anthropic Terraform provider, which is in public beta, represents a Claude Managed Agents agent as the `anthropic_beta_agent` resource. Inside that resource, `multiagent.multiagent_20261001.subagents` decides whether the agent can spawn session threads. The setting is written with one of two optional nested attributes. `disabled` is an empty block with no fields. `enabled` accepts two optional attributes, `inline_agents` and `predefined_agents`.

The first, `inline_agents`, governs whether the agent can define inline agents at the moment it spawns session threads. Its default is enabled. The attribute has its own pair of optional nested attributes, `disabled` and `enabled`, and neither carries any fields, so the choice is written as an empty block such as `{ disabled = {} }`. Deleting `inline_agents` from a configuration does not restore the default, because removal keeps the current value.

The second, `predefined_agents`, lists the predefined agents that this agent can spawn as session threads. The list holds no more than 20 entries. Its default is null, and an empty list has the same meaning as null: the agent has no predefined agents.

The following `multiagent` value enables subagents, turns inline agents off, and names no predefined agents:

```terraform
multiagent = {
  multiagent_20261001 = {
    subagents = {
      enabled = {
        inline_agents     = { disabled = {} }
        predefined_agents = []
      }
    }
  }
}
```

If the `inline_agents` line is later deleted from this configuration, inline agents remain disabled. Writing `inline_agents = { enabled = {} }` states the enabled setting explicitly.